While building a rep report, a data analyst sees a Common Room query fail with the message "applies only to repAction metrics" and can't tell what went wrong. The roi-attribution skill in the Common Room plugin explains it: `commonroom_query_analytics` has two call shapes, and mixing them produces that error.

The first shape returns per-rep counts. It uses metrics such as `metrics: ["recordsAddedToSep"]` and carries no `repMetrics` or `sepDestinations` filters. The second shape returns action counts and rows. It uses `metrics: ["actions"]` or `["records"]` together with `filters.repMetrics`, and `sepDestinations` is optional there.

The fix is to pick one shape. For per-rep counts the analyst removes the `repMetrics` and `sepDestinations` filters; for filtered actions she switches the metric to `actions` or `records`.